**Worked example: which plugin marketplaces a Claude Desktop 3P user receives**

An organization configures Claude Desktop 3P in the Enterprise Admin Console. Priya belongs to three groups, and each has a permission policy (group-specific settings, ranked in the order shown on the page) that sets **Plugin marketplaces**. In each policy, the **Also include the organization’s marketplaces** checkbox is either selected or cleared.

| Rank | List | Checkbox | Marketplaces |
|---|---|---|---|
| 1 | Engineering policy | Selected | `eng-tools` |
| 2 | Contractors policy | Cleared | `vendor-tools` |
| 3 | Data policy | Selected | `data-tools`, `shared` |
| n/a | Organization-wide | n/a | `shared`, `general` |

Engineering is the highest-ranked policy that sets **Plugin marketplaces**, so it decides whether Priya gets marketplaces from anywhere else. Its checkbox is selected, so her set is built in this order:

1. Engineering's own list gives `eng-tools`.
2. Lower-ranked policies contribute only if their checkbox is also selected. Contractors is skipped, and Data adds `data-tools` and `shared`.
3. The organization-wide list adds `general`.

The marketplace `shared` is in two of these lists. Priya gets it with the settings from the first list that contains it, which is Data's, and this holds even if the two entries have a different **Ref**.

Now suppose an administrator drags Contractors to the top. The deciding policy then has its checkbox cleared, so Priya gets only `vendor-tools`, with nothing from Engineering, Data, or the organization-wide list.

One check applies to the marketplace files themselves. Claude Desktop installs only one marketplace of each name, so every marketplace needs a different `name` in its `marketplace.json` file. If `eng-tools` and `data-tools` declared the same `name`, only one of them would be installed.